**Q: How many allowlist entries do I really need for traffic from Anthropic? A colleague says three, or maybe just the `160.79` one.**

Two entries cover Anthropic's published outbound IPv4 ranges, the addresses it connects from to reach your systems:

```text
160.79.104.0/21
153.61.208.0/20
```

The count of three comes from splitting the second range. `153.61.208.0/20` is made up of `153.61.208.0/21` and `153.61.216.0/21`, and one rule for the `/20` takes in both halves. A single entry is not enough: `160.79.104.0/21` carries a mix of traffic, but a rule for it alone matches neither of the two smaller `153.61` ranges.